**My callback gets a `cost_center` value in `session.metadata` from self-hosted Claude Managed Agents. The server validated that before forwarding it, right?**

Don't treat it as verified. The values are whatever the API caller wrote in the session's metadata, so check them against your own records before your callback acts on them.

They reach you through `inference.credentials.assertion.forward_metadata` (`CMA_INFERENCE__CREDENTIALS__ASSERTION__FORWARD_METADATA`). That setting lists the session metadata keys whose values the server sends to the assertion callback, the HTTP endpoint that returns a signed assertion for the model gateway credential. The values arrive as `session.metadata` in the request body. The setting has no default, and it applies only with `inference.credentials.supplier: oauth_exchange`.